**Runbook: operating Managed Agents sessions on Claude Platform on AWS**

*Scope.* On-call engineers use this runbook for Managed Agents sessions, created through `client.beta.sessions.*`, on Claude Platform on AWS. A session runs on either a cloud environment or a self-hosted environment, the latter served by workers that we run. Anthropic operates the platform, so reason about it as first-party and do not explain an alert by pointing to Amazon Bedrock's feature limits, which do not apply. Managed Agents has exactly three differences here, and each has an entry below.

**Alert: a long-running session needs reauthentication.**
Find the time of the most recent user event. A session can run autonomously, meaning with no user events, for at most 6 hours before it must be reauthenticated. Send any user-role event and the session continues.

**Alert: session creation was rejected, and the request attached a memory store.**
Check which kind of environment the request named. Sessions on self-hosted environments cannot attach memory stores on this platform, and the rejection happens at session create. Either point the session at a cloud environment, where memory stores attach as usual, or remove the memory store and keep the self-hosted environment.

**Alert: a self-hosted worker cannot authenticate.**
Identify the credential that the worker presents. An environment key generated in the Console will not work against the AWS endpoint and has to be replaced. Self-hosted workers authenticate with IAM/SigV4 (AWS identities and AWS request signing) or an AWS-Console API key plus the `AnthropicSelfHostedEnvironmentAccess` managed policy. The two key types have similar names, so record in the ticket whether the worker held a Console-generated environment key or an AWS-Console API key.